**The sound wave symbol and the "Stop" button in Claude's chat window**

To speak a prompt to Claude in a browser or in Claude Desktop, open a new chat and look at the lower right corner of the chat window. Selecting the sound wave symbol there makes spoken words appear in the chat input by themselves, and Claude continues the conversation after each finished prompt. The spoken session does not end after one answer; it lasts until "Stop" is clicked in that same corner. These two controls start and end voice mode.